**Crop, analyze, verify: equipping a model for image work**

A model that can crop an image, examine it over several iterations, and check its result visually has what it needs for its strongest vision performance. This holds for Claude Opus 5, whose visual results peak when tools provide those abilities. If cost is a factor in deciding between supplying tools and relying only on thinking, tools are the more cost-effective choice for Claude Opus 5 vision tasks.